Progress-update `thinking` blocks are how Claude Sonnet 5.5 returns its longer between-tool notes under `thinking: {"type": "between_tools"}`, the Claude API setting with no up-front thinking. Any note beyond a sentence or two arrives this way, and the block shows a summary of it. Return each block unmodified along with the rest of the assistant turn. What the model gets from a returned block is the complete note it originally wrote, even though the client saw only the summary.